**Is Claude Sheets still limited to certain paid plans, or can I use it on Free?**

Free users are included. Anthropic announced in the Claude changelog that Claude Sheets, the feature in which Claude builds an editable spreadsheet from a chat request, had become generally available and was rolling out on all plans, with the Free plan named explicitly. The announcement described this as a rollout. Enterprise plans carry one added condition from the same entry: for eligible organizations that hadn't chosen a setting, Claude Sheets was set to turn on by default on January 6, and the Help Center lists which organizations can use it.